# Troubleshooting: messages during self-hosted Agent Proxy setup

These entries cover setting up the self-hosted Agent Proxy (public beta) for Claude Code runners on a Linux VM.

## The CA script prints `FAIL`

The script that creates the proxy's certificate authorities (CAs) has guards that stop it early, where `DEST` is `/etc/agent-proxy`:

```bash
case $PROXY_SAN in *'<'*) echo 'Set PROXY_SAN first' >&2; exit 1 ;; esac
if [ -e "$DEST/interception-ca.pem" ] || [ -e "$DEST/tls.crt" ]; then
  echo "$DEST already holds certificates" >&2; exit 1
fi
```

- **`Set PROXY_SAN first`**: the placeholder is still there. Enter the address that runners connect to.
- **`/etc/agent-proxy already holds certificates`**: `interception-ca.pem` or `tls.crt` exists. If you want to renew the listener certificate or change its address, replace the serving CA.
- **`Another account owns or can write /etc/agent-proxy`**: correct the folder's owner and permissions, and run the script as root.

## Sessions fail with `Required update to continue`

The environment has an Agent Proxy key, and the runner started with an outdated Claude Code. New and running sessions can both fail. Every runner in the environment needs v2.1.352 or later before the first key is issued, even runners that bypass the proxy. Prepare the runners for the update, update Claude Code, and replace each running runner, or stop it if it is on-demand. That last step interrupts sessions and can lose unpushed work.

## `sudo -l` lists `log_input`, `log_ttyin` or `LOG_INPUT`

The key script, `/usr/local/sbin/save-agent-proxy-key` (root-owned, mode 755), takes the key with `read -rs`, stores it with `printf '%s' "$KEY" > "$KEY_FILE"`, and prints `Saved`. It normally starts like this:

```bash
sudo -u agent-proxy bash /usr/local/sbin/save-agent-proxy-key
```

With input logging on, `sudo` can record the key. Sign in as root without `sudo` and run this instead:

```bash
runuser --pty -u agent-proxy -- bash /usr/local/sbin/save-agent-proxy-key
```

Issue the key only after the `Agent proxy key:` prompt appears.